**Q: I'm writing a parser for the Enterprise Frontier Safeguards `features` map in the beta User Profiles API. Which keys exist, and what should I do about missing or unknown ones?**

The `features` map of `BetaUserProfileEfsProgram` documents three keys:

- `data_retention_exemption`: use of models that normally require data retention, without the data being retained.
- `cmek`: customer-managed encryption keys.
- `storage`: customer-owned storage.

Every feature that the caller's organization may read has a key, whether or not it is approved, so the presence of a key does not show approval. A missing key does not mean that the feature is inactive. Anthropic, which approves entities and may approve features under Enterprise Frontier Safeguards, may add features, so your parser should ignore any key that it does not recognize.